Anthropic's eligibility list for zero data retention (ZDR) comes in versions. Claude Platform companies can match their end customers against it and then mark the eligible ones on their user profiles. Whenever Anthropic adds companies or takes them off, the result is a new version, and Anthropic can also retire a version. Marks that are already on user profiles are unaffected by both events, so there's no need to send them again.